**Errors from Disable API Key**

Disable API Key, the Claude API endpoint `POST /v1/organizations/api_keys/{api_key_id}/disable`, has two specific error codes: `api_key_requester_unconfirmed` and `sandbox_egress_restricted`. Each comes with HTTP status 403, and the code is found at `error.details.error_code` in the response body. Beyond these two, the endpoint can also return the general HTTP errors that any method can return.